**Building an install link for your own Claude Code plugin**

To make a link that takes VS Code users to installing your own Claude Code plugin, start from a working link and swap two values: put your plugin's name after `plugin=` and your marketplace's source after `marketplace=`. A marketplace name won't work in that second spot. A good starting point is the Claude Code VS Code extension's `install-plugin` URL for `code-review`, a plugin in Anthropic's official marketplace:

```text
vscode://anthropic.claude-code/install-plugin?plugin=code-review&marketplace=anthropics/claude-plugins-official
```